**Inherit** is what a Slack channel shows for Claude Tag's **How should Claude work in channels with guests** setting when it has no value of its own. The channel then takes the value from its workspace, or from the **Slack** page. The setting applies to every guest channel the scope covers, so to open one channel rather than a whole workspace, set it on that channel's own page.